**Q: Total beginner with the Claude Agent SDK here. I found the multi-agent research demo and it looks amazing. Should I just clone that and figure it out as I go?**

Hold off on it for now. If you haven't built anything with the Agent SDK yet, get a minimal agent running before you take on a full application. You have two small starting points. The Agent SDK quickstart takes you through building a first working agent in TypeScript or Python and includes the setup steps. The Hello World project is a minimal TypeScript project in the `claude-agent-sdk-demos` repository, for when you prefer to begin from code you clone. Once one of those runs, move on to a larger demo such as the multi-agent research system in the same repository.